Nightly rates change with the dates searched and fares change with party size, so Claude Commerce Agents does not model them, or a seat, as variants of a product. Instead the backend receives those dimensions as search filters and computes the figure for that request, as the travel example in Anthropic's anthropics/commerce-agents repository does for stays. Room types that a booking engine stocks and prices apart are still allowed as variants of a property. The record returned for a per-request price or availability is a quote for that context.